# Troubleshooting: "This attestation may have a comment that couldn't be loaded."

**Where it occurs:** the Security posture page in claude.ai, where members save attestations on controls, and where an attestation can have a stored comment.

**Symptoms:** The message shows on the attestation and in the dialog box, and you cannot click **Attest**. It appears on every attestation, whether or not that attestation has a comment. Your role makes no difference, and an Owner might see it too.

**Possible causes**

| Cause | Who sees the message | Effect of a reload |
| --- | --- | --- |
| The page failed to load the comments for you | You, while another member might load the page without it | Can end the message |
| One stored comment cannot be loaded | Every member, because the organization's comments load together | Might not end the message |

In the second case, the page does not tell you which comment is the problem.

**Steps**

1. Reload the page and try the save again.
2. If the message remains, contact your Anthropic account team.
3. Ask another member who can attest whether the message appears for them as well. The answer helps distinguish the two causes.

**Avoid at every step:** Do not clear the attestation, either before or after the reload. Clearing deletes any comment on that attestation permanently, and the message can still be on every attestation afterward.

**Similar message:** Clearing behaves differently for the message about a comment that the page "no longer shows for your organization". There, clearing does end the refusal, but it irreversibly deletes the hidden comment and ends an attestation that is still in effect.